Priya writes backend code for a logistics company and spends most of her day in a shell. She has never worked with an AI coding tool and wonders whether there is an introduction pitched at someone like her, without machine learning prerequisites.

Anthropic's webinar "Claude Code in an Hour: A Developer's Intro" is aimed at that audience. It is a hands-on session built for developers who are comfortable in a terminal and have some coding experience but are new to Claude Code, a tool for delegating coding work from the terminal. No AI expertise is required, so Priya's lack of background is no obstacle.

The webinar is available on demand. Her one piece of preparation is what attendees are asked to bring: a codebase they care about. For Priya, that could be the shipment-tracking service she maintains.